**Q: I thought "Clear OAuth State" in the MCP Inspector TUI only wiped local tokens. Can it affect anything on the authorization server?**

It can. Clearing OAuth state from the Auth tab of the MCP Inspector TUI (press `s` while the Auth pane is focused) also revokes the grant at the authorization server, provided that server advertises a revocation endpoint. The action disconnects a live connection too.

If you want to clear the state while leaving the grant intact at the authorization server, set `oauth.revokeOnClear: false` on that server's entry, and the TUI skips the revocation step. Because the setting lives on the server entry, you choose the behavior separately for each server you test.